Ownership of the Model Context Protocol (MCP) conformance suite rests with the maintainers of the Conformance Testing project. Requirements and scenarios that concern transports are supplied to the project by a separate group, working in coordination with those maintainers as a contributor and holding no ownership of the suite. That contributor is the MCP Transports Working Group.